**Two ways to lose an MCP role involuntarily**

Violating the Code of Conduct, or failing to participate over a sustained period, can cost someone their role in the Model Context Protocol (MCP) project. The role is taken away only after an appropriate review has taken place. The contributor ladder, which defines the project's roles and how people move between them, calls this revocation removal.